**Working samples for reading, creating and templating plugin settings**

Someone adding a `.local.md` settings file to a Claude Code plugin can start from three working samples. For a hook that reads settings and acts on them, there is `read-settings-hook.sh`. A command that creates the settings file is shown in `create-settings-command.md`, and a template of the file itself is `example-settings.md`. All three are in the `examples/` directory of the plugin-settings skill, part of the plugin-dev toolkit in anthropics/claude-plugins-official.